**Q: We're an AWS shop calling Claude through bedrock-runtime. Would we need the direct Claude API to get JSON that matches a schema?**

You wouldn't. The feature is structured outputs, which make Claude's response follow a JSON schema sent with the request, and its status is stable on Amazon Bedrock, including Amazon Bedrock (bedrock-runtime). It is also stable on Claude Platform on AWS, the other AWS route, and on the Claude API itself. All of these carry the same status, so schema-matched output gives you no reason to leave bedrock-runtime. The model must still be one that supports structured outputs, such as `claude-opus-5-6`.